A developer at a freight brokerage wants Claude to look up quotes on carrier websites that offer no API. Her team already runs a Playwright-based browser that can open pages, click and take screenshots, but no provider's driver fits it.

The browser toolset in Anthropic's Python and TypeScript SDKs (beta) covers this case. She writes a driver, the code that operates the browser, as a subclass of `BetaAbstractBrowserToolset20260801`. In it she overrides only the members her browser supports, such as `navigate`, `left_click` and `screenshot`.

Every member she leaves unimplemented is sent to the API as disabled. If her model, `claude-opus-5-6`, calls one anyway, the SDK returns an error and the run continues. One exception applies: overriding `execute` changes which members are sent as disabled. The SDK then counts every member as implemented, so she would turn off the ones she can't serve with `configs`.